Priya runs a cleaning company and worries that wages will come due before her clients have paid. Step 5 of the cash-flow-snapshot skill in Anthropic's Small Business plugin flags risks, and its worked example shows two kinds.

The first is a payroll crunch, raised when payroll falls before receivables arrive on their lag-adjusted dates (due date plus the customer's mean payment lag). It is assessed on low-band inflows, the pessimistic end of the forecast. In the sample data, payroll of USD 22,000 hits April 15 while low-band inflows through April 14 are USD 0, and the recommendation is to confirm receivables timing with Acme and BlueSky before April 14.

The second is late-payer risk, where a customer's habitual lag pushes an invoice past payroll. Acme Corp's 18-day lag moves its April 10 invoice to April 28.